"Needs an eval" does not have to block a Claude API tradeoff such as reduced effort or a smaller model. Collect real requests from production logs, or write them by hand, and freeze them so all configurations see the same set. Pick a way to judge each output. Then write a script that takes one configuration, runs the frozen requests through it and prints pass rate and cost per task; looping that script over configurations produces the sweep. Together these pieces form a minimal eval.